The integration-management skill in Anthropic's claude-for-legal repository (corporate-legal plugin) does not require the purchase agreement to start a post-closing tracker. It can initialize from a deal summary or term sheet, an integration to-do list or post-close checklist from outside counsel, an existing workplan or tracker, a closing checklist, or a Required Consents list alone. With nothing written down, a plain description of the deal is enough. Because the tracker is designed to be built out progressively, partial inputs yield a starter tracker that the attorney fills in.